Even with cache hits on every turn, a long conversation sent to the Claude API travels in full with each request, and the API must handle the entire upload once more before the model begins. This marks the limit of prompt caching: it removes the model's re-reading of the prefix and leaves the re-sending of the conversation in place.